**Choosing a host architecture for a Claude Enterprise MCP tunnel**

When picking a Linux host or Kubernetes nodes for an MCP tunnel in Claude Enterprise, check the architecture against what the release targets. A machine of type `linux/arm64` is covered by release 3.0.0, and so is one of type `linux/amd64`. These two platforms are the ones provided for the release's images, the tunnel client `tunnel-client` and the proxy `tunnel-gateway`.